Marisol has a client review after lunch and asks for a brief on the family's private funds. One platform is slow to answer, and she worries she will be handed a document with a hole in it. The alts-brief skill in Anthropic's Claude for Financial Advisors plugin (GitHub repository anthropics/claude-for-financial-advisors) tells Claude to finish every platform read within the same turn. Its stated reason is that "a slower brief is the fallback, a half-built one never is." Two things do not count as outstanding. One is an `IDENTITY MISMATCH` return, which becomes a question for the advisor about which client is meant. The other is a Step 2 liquid-book read that is waiting for the advisor to name the book of record and so hasn't been dispatched. The skill also says no failure is fixed by dispatching the same read again.